The `create` method on `client.messages.batches` in the Anthropic Python SDK submits the second Claude Message Batch, the one holding requests that a safety classifier refused in the first. It receives the rebuilt requests through its `requests` argument.

```python
if retries:
    batch = client.messages.batches.create(requests=retries)
    print(batch.id)
```

`retries` is the list of those rebuilt requests, each aimed at another model, and `client` is an `anthropic.Anthropic()` instance. The `if retries:` guard means the call runs only when refusals were found. The new batch's ID is read from `batch.id`.